**`inferenceVertexRegion` and `inferenceVertexBaseUrl` (Claude Desktop on 3P)**

`inferenceVertexRegion` is a string configuration key for Claude Desktop on 3P with Google Cloud's Agent Platform (formerly Vertex AI). It names the GCP region where your Vertex AI Claude models are deployed, for example `us-east5`. Its companion `inferenceVertexBaseUrl`, also a string, holds a Private Service Connect endpoint and is needed only if you use one. Both keys have been available since Claude Desktop 1.2581.0. In the in-app configuration window they appear as **GCP region** and **Vertex AI base URL**.